**MCP error code allocation policy**

The error code allocation policy, defined in the 2026-07-28 revision of the Model Context Protocol (MCP) specification, partitioned the JSON-RPC server-error range in two:

- `-32000` to `-32019` is legacy. Existing SDK usage is grandfathered, but no new codes are allowed.
- `-32020` to `-32099` is reserved for the MCP specification.

Codes introduced in earlier drafts of that revision were renumbered to match.